How does the agent learn what your tool produced? In Claude Managed Agents the client executes custom tools, so the client also reports the outcome by posting an event to the session. With the TypeScript SDK, a tool whose output is the string "All 42 tests passed." is answered like this:

```typescript
await client.beta.sessions.events.send(
  session.id,
  {
    events: [
      {
        type: "user.custom_tool_result",
        custom_tool_use_id: "sevt_abc123",
        content: [{ type: "text", text: "All 42 tests passed." }],
      },
    ],
  },
);
```

The method sits under `client.beta`, and `sevt_abc123` stands for the ID of the tool call event. The event type to remember for returning output is `user.custom_tool_result`.